# Three MCP configuration mistakes in the Claude Agent SDK for TypeScript

**Mistake 1: editing `mcpServers` after the session has been started.** A developer passes an options object to `query()`, then adds a server to that same object and waits for its tools to appear. They never do. Version 0.3.349 changed `query()`, `startup()` and `prewarm()` to take a copy of the options that a session is sent, so later edits to those objects stay on the application's side. The rule covers `agents`, settings and tool lists as well as `mcpServers`. Put everything in the object before making the call.

**Mistake 2: leaving a server's `type` blank.** An application builds server entries from a form and hands them to `setMcpServers()`, and one entry has an empty `type`. Version 0.3.352 changed the method to refuse such a server with a clear error, and a null `type` gets the same refusal. Validate the value before calling, or surface the error to whoever filled in the form.

**Mistake 3: assuming that an aliased shell tool is treated more lightly.** The `toolAliases` option can put an MCP tool in place of `Bash`. Version 0.3.348 changed auto mode to check that substitute exactly as it checks `Bash`. Plan for the replacement tool to meet the same auto mode check as the built-in one.